Last week the admin of a comic-book lettering tool on Claude Platform stopped Anthropic's reviewers from examining what automated safety monitoring finds in one workspace. Now a developer is hunting for a second setting that logs Anthropic staff views, and for a way to undo it later.

Neither step exists here. With Enterprise Frontier Safeguards (EFS) or Enterprise Data Controls (in beta on Claude Platform), Access Transparency turns on automatically. On Claude Platform or Claude Models on Google Cloud (Anthropic managed), any one of these actions does it:

- turning off Anthropic Human Review, which the admin did
- attaching a customer-managed key
- turning on EFS

It applies to that workspace alone, starts recording within 2 hours, and can't be turned off. The records are `anthropic_access` events in the Compliance API Activity Feed. On Google Cloud, using EFS is the only way to turn off Anthropic Human Review.